**Q: Someone told me prompt caching got way cheaper with the 5.1 models. All of it, writes included?**

Only reads. When Claude Fable 5.1 and Claude Mythos 5.1 launched on September 1, 2026, a prompt cache read was cut to $0.25 USD per million tokens (MTok), which is 0.025x the base input price. Cache writes were unchanged, and the base price stayed at $10 / $50 USD per MTok, the same as Claude Fable 5.

In practice, one million input tokens read from the cache cost $0.25 rather than the $10 base input price. Apply that rate to these two models only. The price of a cache read differs by model, so look it up separately for any other Claude model you use.